**The two halves of `source` in an Inference hooks frame**

`source` is the object in an Inference hooks frame (the request body Anthropic posts to a Claude Enterprise organization's AI security server) that says where the request originated. Its `application` key names the Claude product, and its `client` key names the kind of app in which that product is used.

```json
"source": {
  "application": "claude-ai",
  "client": "web"
}
```

One product can show up with different clients: Claude Code, for example, can be used in a command-line tool or a desktop app. Both keys are advisory and do not form a trust boundary.